The batch size trade-off in Claude content moderation concerns how many user messages go into one prompt. Increasing that number can lower costs, but it might also bring a slight decrease in the quality of the moderation. Because the two effects pull in opposite directions, finding the optimal size for an application's specific needs might require some experimentation. A related setting is `max_tokens` in the Claude API call, which might have to be increased so that longer responses fit.